**`stop_details` on Managed Agents session idle events (Anthropic TypeScript SDK)**

`stop_details` was added to Managed Agents session idle events in version 0.130.0 (2026-09-30) of the Anthropic TypeScript SDK, together with a refusal stop reason. The same version extended Managed Agents session errors with repository error types. One release earlier, version 0.129.0 (2026-09-28) had given the Managed Agents events list filter typed event type values.